**`.claude-plugin/marketplace.json` in a two-route rollout**

`.claude-plugin/marketplace.json` is the file that lays out a Git repository as a plugin marketplace by listing the plugin it contains.

```
.claude-plugin/marketplace.json
```

A Team or Enterprise organization that rolls out its plugin through both organization settings on claude.ai and Claude Code managed settings starts by putting the plugin in a Git repository with this file. The same repository then serves as the marketplace for both routes.